**`border-width-regular` in MCP Apps for Claude**

`border-width-regular` is a border width token, one of the style variables that the host client automatically passes to an MCP App in Claude. MCP Apps are interactive interfaces that appear in Claude's conversational flow. The token's value is `0.5px`, and it is the only token in the border width family. An app applies it as a CSS custom property:

```css
border-width: var(--border-width-regular);
```